**`mcp_servers` and related agent fields across SDKs**

`mcp_servers` names an agent's MCP servers in Claude Managed Agents (beta), and it is spelled differently in some SDKs, as are several neighboring fields.

| Field | Java, PHP | C# | Go |
| --- | --- | --- | --- |
| `mcp_servers` | `mcpServers` | `McpServers` | `MCPServers` |
| `allowed_domains` | `allowedDomains` | `AllowedDomains` | `AllowedDomains` |
| `blocked_domains` | `blockedDomains` | `BlockedDomains` | `BlockedDomains` |

C# and Go also capitalize `Tools`, `Model`, `System` and `Skills`. In Ruby, `system` carries a trailing underscore and is written `system_`.